A log-analysis tool sends three kinds of material to Claude: stack traces, configuration files and engineers' written notes. To prepare for moving from Claude Haiku 4.5 to Claude Haiku 5.5, its developer multiplied every stored token count by 1.3 and planned to use the results as hard limits.

That multiplier is fine as a first estimate but too rough for exact limits. Claude Haiku 5.5 uses a newer tokenizer (the part that cuts text into tokens), and the increase over Claude Haiku 4.5 is approximately 30 percent. The precise increase depends on the content, so nothing guarantees that traces, configuration files and notes all grow by the same proportion. A better approach is to take real samples of each kind of material, recount their tokens for Claude Haiku 5.5, and derive the limits from those measured counts.